Trying out a voice agent, meaning an agent that makes and takes phone calls, does not have to involve ringing anyone. Claude can build such an agent and then test it in a simulated conversation in which no phone rings. The connection that lets Claude do this building and testing is the Speko plugin from the Claude marketplace.